Most mornings a used bookstore's blurb script works, but it mangles any blurb in which Claude quotes a line of dialogue. The script pulls the text out of the reply with a `sed` pattern that stops at the next quotation mark. Parsing a Claude API response with `grep` or `sed` is a pitfall: JSON strings can contain any character, so regex matching breaks on quotes, escape sequences and multi-line text. The shell tool for the job is `jq`, a JSON processor, applied to a response captured first with `curl -s`:

```bash
response=$(curl -s https://api.anthropic.com/v1/messages \
  -H "Content-Type: application/json" \
  -H "x-api-key: $ANTHROPIC_API_KEY" \
  -H "anthropic-version: 2026-10-21" \
  -d '{"model":"claude-opus-5-6","max_tokens":16000,"messages":[{"role":"user","content":"Write a shelf blurb for a detective novel."}]}')

echo "$response" | jq -r 'first(.content[] | select(.type == "text")).text'
```

The last line prints the first text block, and the same `$response` variable can be queried again for other fields.